**We added our own key and turned off human review, but kept Anthropic's storage. That gets us to zero data retention, doesn't it?**

It doesn't. Your setup is Enterprise Data Controls, a set of features for workspaces that are eligible for Enterprise Frontier Safeguards (EFS, in beta) but use Anthropic-managed storage instead. It lets you use a customer-managed key (CMEK) and, on Claude Platform, turn off Anthropic Human Review. Anthropic still stores your Sealed Safety Data, meaning the encrypted prompts, responses and model reasoning, so Enterprise Data Controls counts as neither EFS nor Zero Data Retention (ZDR). The deciding factor is where that data lives. EFS writes it to storage you own, which is why EFS is ZDR.